`create: false`, set under `runtimeClass` in `cma-values.yaml`, prevents the self-hosted Claude Managed Agents sandbox chart from making a class of its own on Amazon EKS. It sits next to `name: runc`, which points sandboxes at the Kubernetes RuntimeClass for `runc`, the standard container runtime. Add both values to this sandbox values file:

```yaml
runtimeClass:
  name: runc
  create: false
```